A language-tutoring app relies on an agent's saved notes about each learner. The developer is moving the app from hosted Claude Managed Agents to a self-hosted server and wonders which component keeps those notes in sync after the move.

The notes live in memory stores, and on a self-hosted Claude Managed Agents server your workers sync them. Workers are the processes you deploy for a `self_hosted` environment, and they poll the server for work. They must be prepared in the same way as workers that handle memory stores in self-hosted sandboxes.

The tutoring app has a second task as well. A self-hosted server starts empty and can't import resources from the hosted service, so the developer creates the memory stores again and updates their IDs in the client.